**Result type names: legacy versus current code execution**

*Quick one: which result types does the Claude code execution tool return, old version and new?*

The legacy Python-only version, `code_execution_20250522`, returned `code_execution_result`. The current versions of this Claude API sandbox tool, `code_execution_20250825` or later, split results by kind of operation. Bash commands produce `bash_code_execution_result`. File operations produce types matching `text_editor_code_execution_*_result`, where the asterisk stands for the part of the name that varies.

A Bash result carries the command's output and return code, and arrives as the `content` of a `bash_code_execution_tool_result` block:

```json
{"type": "bash_code_execution_result", "stdout": "   A  B  C\n0  1  2  3\n1  4  5  6", "stderr": "", "return_code": 0, "content": []}
```